Once a page from your site is already turning up in Claude outputs, you can ask Anthropic directly to cut off access to it. You must show that the URL is yours, for example by using a domain-specific email address. Other valid evidence is an SSL certificate, a domain registration payment receipt, a WHOIS lookup result, or an ICANN registration. Send that proof in an emailed request to block the URL, which works for content of any type.